`/claude-api migrate`, the subcommand of the `claude-api` Agent Skill that updates code for a newer Claude model, covers refusal handling in two ways. It adds a check for `stop_reason: "refusal"` that runs before the code reads the response content. It also updates existing fallback code that was written against earlier preview shapes.